**Q: I run marketing and I'm not a lawyer. What happens if I use `/ip-legal:clearance` to check a product name?**

A: You get a warning with the results. `/ip-legal:clearance` is the first-pass trademark clearance triage in the ip-legal plugin of Anthropic's claude-for-legal repository, and it has a non-lawyer gate. Before issuing output, Claude is told to read the `## Who's using this` section. If the Role there is Non-lawyer, Claude is to warn that the output "is a research triage, not legal advice." The warning adds that adopting, filing or investing in the mark on the triage alone has legal consequences, including being sued for infringement over a mark that "passed" the check. It also says a registered trademark attorney needs to evaluate before you move.